Screenshots from a teammate show a list of keys on the Claude Console's Data retention page, but the admin of a wine-pairing assistant sees no such list on her own screen.

The dropdown menu at the top of that page controls what appears, and setting up a customer-managed encryption key (CMEK) on Claude Platform uses two of its settings. Picking **Organization** brings up the **Encryption keys** section when it's missing; that is where an AWS KMS key gets added and verified. Picking a named workspace is how you attach the key: choose it under **Encryption key**, click **Save**, tick the documentation checkbox, and click **Confirm**.

Check the workspace name in the dropdown before saving. The attachment is irreversible, with no removal or replacement, and Anthropic can't recover the protected data if the key is deleted.